A science journalist interviewing a stem cell team keeps hearing that the researchers can predict what a cell will become from sequencing data. He wants to understand how that could work before he writes it up. The veloVI reference in the scvi-tools skill of Anthropic's bio-research plugin, in the knowledge-work-plugins repository, explains the idea under the name RNA velocity.

RNA velocity estimates the future state of cells by modeling two forms of RNA. Unspliced RNA is newly transcribed and still contains introns. Spliced RNA is mature mRNA whose introns have been removed. The ratio of unspliced to spliced RNA indicates whether a gene is being upregulated or downregulated. For the journalist, the short version is that comparing new transcripts with mature ones shows which way a gene's expression is moving, and those directions inform the estimate of the cell's future state.